**My manager keeps asking what our Claude Platform on AWS traffic costs. I found platform.claude.com, but how does an AWS customer get in?**

Go in through the AWS Console. That is the sign-in route to the Claude Console, the site at platform.claude.com, for customers of Claude Platform on AWS, the Anthropic-operated offering accessed with an AWS account.

Once inside, you can look at usage, cost, and workspaces, which should cover your manager's question. The Claude Console also provides quota visibility and usage analytics. For changes to the subscription or to billing, use AWS Marketplace instead, since AWS is the invoicing party for Claude Platform on AWS.